**Q: I thought supplier-quote-request only kicks off after a supplier quality problem. Is that its only trigger from another skill?**

No, a quote can start it too. The quality route is Chain 5 of the Claude for Manufacturing plugin, "supplier-caused escape to alternate source." There, supplier-quote-request is the final step, triggered by `root-cause-capa`, so that a quality finding starts a sourcing action. The skill describes this as a cross-area handoff that essentially never happens today.

The other route is a quote that needs an outside process or a bought-in item priced. After the buyer decides, the awarded bid returns to `quote-build` as a sourced outside-processing line. A direct request from a person can also start the skill.